**Q: I'm planning to build on the dataset that `data-consolidate` emits. What does it look like, and is the Excel format the part I can rely on?**

Rely on the shape. The Claude for Manufacturing skill says that XLSX is the v1 writer, not a commitment, and that the shape is the contract, as defined in `../../shared/contracts/consolidated-dataset.md`. The dataset is one queryable workbook with one tab per input entity. It includes `inventory`, which holds on-hand quantities by part and location instead of a single total on `parts`. An `ncrs` tab appears where an export of NCRs (nonconformance records) was read, and `routings` and `operation_actuals` tabs appear where those sources exist.